**Where the MCP time-to-live caching design was recorded**

Anyone tracing how time-to-live (TTL) caching of list results was designed for the Model Context Protocol will arrive at a Standards Track proposal that Caitie McCaffrey created on 2026-04-09. That proposal is SEP-2549, "TTL for List Results", and it reached Final status. It shows the accepted design frozen at finalization, so it can differ from the protocol as it stands later. When the two disagree, the current MCP specification and its changelog take precedence over SEP-2549.